Setting only the HTTP method is no longer enough to construct a request object in the Claude API Java SDK release for API version `2026-10-21`.

```java
// Throws IllegalStateException
HttpRequest request = HttpRequest.builder()
    .method(HttpMethod.GET)
    .build();
```

These lines succeeded in v2 and produced a request with a `null` base URL. Now the missing base URL stops the build with an exception. Insert a call such as `.baseUrl("https://api.anthropic.com")` ahead of `.build()` to give the `HttpRequest` what it requires.